**Q: Why would `tools` affect old thinking at all? It isn't in `messages`. And how do I get one tool-free turn?**

Position is the reason. On Claude models with preserved thinking, such as Claude Sonnet 5.5, `tools` comes before all of the thinking in a conversation. Adding, changing or removing a tool there invalidates the thinking already present, and a single reworded sentence in a description is enough. Deferred tools are the exception. A request with invalid thinking fails the prefix check and can get a 400 error.

For a turn with no tool use, send the identical `tools` array and set this on that one request:

```json
{ "tool_choice": { "type": "none" } }
```

Emptying or omitting the array would count as removing tools, so leave it exactly as it was.